Where does an international hiring project currently stand? In Anthropic's claude-for-legal employment-legal plugin, five YAML fields answer that. `strategic_commitment` says whether the move is testing or long-term. `eor_or_entity` holds EOR (employer of record), entity or undecided. `outside_counsel_engaged` and `pe_risk_flagged` are each true or false, the latter covering permanent establishment risk. `last_updated` carries an ISO date. All five belong to the expansion tracker, the persistent file that the international-expansion skill creates for a country.